A retry loop that resends every failed create call is wrong for workspaces created with your own Amazon S3 bucket under the Enterprise Frontier Safeguards beta. Branch on the Claude Admin API error code instead. When the workspace was made despite the error, stop and don't repeat Create Workspace; that outcome is `workspace_created_incomplete`. When nothing was made and the response's `Retry-After` header states how many seconds to pause before resending, the code is `authorization_check_unavailable`.